**Q: Our stack includes CrowdStrike, Okta and Splunk. I believe all three have an integration for monitoring Claude. Correct?**

Correct. Anthropic names CrowdStrike, Okta and Splunk among the providers with Claude Compliance API integrations. That API gives enterprise security and compliance teams programmatic access to Claude conversation content and activity events. Other providers named in Anthropic's announcement, dated May 21, 2026 and later updated, include Check Point, Cloudflare, Datadog, Fortinet, IBM Guardium, Microsoft Purview, Netskope, Palo Alto Networks, Proofpoint, SentinelOne, Wiz and Zscaler. These names are only part of the set: Anthropic says that over 100 providers offer integrations, with the full list in the Help Center.